The containers for Anthropic's browser-use-demo quickstart have started on a workshop instructor's machine, and she needs to know where to type requests and how to show the class what the automated browser is doing. The demo exposes three interfaces. The main UI, a Streamlit interface where prompts are entered, is at http://localhost:8080. The NoVNC browser view, which is for seeing the browser, is at http://localhost:6080. Anyone who prefers a VNC client can connect any such client to localhost:5900. For her class, the instructor can open port 8080 in one window and port 6080 in another, then try one of the README's example prompts, such as "Navigate to news.ycombinator.com and tell me the top 3 stories", and watch the browser in the second window.